**Start with the unsorted scans and downloads**

It can be tempting to give an assistant only the finished, well-labeled audit documents and hold back the stray scans and downloads. The better choice is to include the disorder and begin with the "to be organized" folder if there is one. Poor file names are workable because the content of a file shows what it is, and Claude Cowork in the Claude desktop app can identify badly named files on that basis.